Team plan users who wanted Claude to look up the two-step verification codes that sites request during a browser task gained that option in general availability, as announced on December 18, 2026. Subscribers on three other plans, Pro, Max, and Ultra, could use it before then. The announcement appeared in Anthropic's Claude changelog under the heading "Have Claude find verification codes on Team plans."